After an hour of letting Claude refactor a reporting module, Rafael scrolls up through the conversation with a notepad, listing which files were touched. The Claude Code VS Code extension can show him directly.

He opens the VS Code Command Palette with `Cmd+Shift+P` on Mac or `Ctrl+Shift+P` on Windows or Linux and runs **Claude Code: Review Session Changes**. A diff tab opens with the files Claude edited in the current session, meaning the current conversation. The tab is read-only, so it is for reading the changes, not adjusting them.

Rafael shouldn't treat the tab as a complete record, because it can omit some files. Files changed only by shell commands are one example, so a file that Claude altered by running a script may not appear there.